**The `anthropic-workspace-id` header on Claude Platform on AWS**

`anthropic-workspace-id` names the workspace in the Claude Platform on AWS curl sample for Get Review Item, the beta Compliance API endpoint (`GET /v1/compliance/review/items/{item_id}`) that returns a message flagged for review:

```bash
-H "anthropic-workspace-id: $ANTHROPIC_AWS_WORKSPACE_ID"
```

The header accompanies the rest of the request rather than replacing any of it. The AWS sample still sends its SigV4 credentials and `anthropic-version: 2026-10-21`. The samples for the direct Anthropic API and for Google Cloud (Anthropic managed) don't include this header.